**Q: I'm new to the Claude API's beta computer toolset. Is there a way to keep a key pressed down for a while instead of just tapping it?**

There is: the `hold_key` action. It holds down a key or key-combination for a specified duration, whereas the `key` action presses a key or key-combination. In the beta Messages reference it appears as a tool use block with `name: "hold_key"` and `toolset_name: "computer"`, and its input type is `BetaComputerHoldKeyInput`. There is no separate notation to learn, because `hold_key` uses the same key syntax as `key`, where "+" combines modifiers with a key, as in "alt+Tab". This input holds the Down key for two seconds:

```json
{"text": "Down", "duration": 2}
```